**Where to turn on programmatic tool calling or input examples in Go**

A Go developer who wants programmatic tool calling, or who wants to give Claude sample inputs for a tool, can stay on the non-beta types of the Anthropic Go SDK. There is no beta header to send and no reason to switch to `client.Beta`. Both features are set by filling in a field on the tool definition itself, which is `anthropic.ToolParam`: `AllowedCallers` for programmatic calling and `InputExamples` for the samples.

```go
AllowedCallers: []string{"code_execution_20260120"},
InputExamples:  []map[string]any{{"order_id": "A-1001"}},
```